The Transcripts tab of the full report viewer is where a case's artifacts appear during `/claude-api hillclimb`, the claude-api skill's loop for improving a Claude-powered app against a fixed eval. The viewer ships with prebuilt slots, and the eval runner only has to fill them. The artifacts in question include input images or PDFs, computer-use screenshots, generated HTML, SVG or plots, and files the model wrote. When the full viewer is not in use, the reviewer opens each artifact from its referenced path instead.